Steph Soderborg, on Anthropic's product strategy and operations team, used Claude Tag (Claude inside Slack) to consolidate all the Slack requests for an upcoming feature so she could notify each sales rep who had asked for it on a customer's behalf. Anthropic reported on August 28, 2026 that the list came back in about 26 minutes and included roughly 24 accounts. It had one line per requester, giving Slack handle, team, account, and a link to the original ask.